Marta maintains an internal Go tool for a publishing house. She needs to inspect, change or remove a single item attached to a session, and she keeps getting compile errors because she passes two IDs, the session's and the item's.

In the Anthropic Go SDK, the beta methods `Get`, `Update` and `Delete` on `client.Beta.Sessions.Resources` accept `resourceID` as their only positional ID, followed by a params struct. This holds although the path, /v1/sessions/{session_id}/resources/{resource_id}, contains both IDs.

```go
got, err := client.Beta.Sessions.Resources.Get(ctx, resourceID, getParams)
updated, err := client.Beta.Sessions.Resources.Update(ctx, resourceID, updateParams)
deleted, err := client.Beta.Sessions.Resources.Delete(ctx, resourceID, deleteParams)
```

`Get` takes `anthropic.BetaSessionResourceGetParams`, sends GET and returns `*anthropic.BetaSessionResourceGetResponseUnion`. `Update` takes `anthropic.BetaSessionResourceUpdateParams`, sends POST and returns `*anthropic.BetaSessionResourceUpdateResponseUnion`. `Delete` takes `anthropic.BetaSessionResourceDeleteParams`, sends DELETE and returns `*anthropic.BetaManagedAgentsDeleteSessionResource`.